**Finding a Claude project a colleague shared**

When a coworker on a Claude Team or Enterprise plan shares a classic project, the recipient hears about it by email. To locate that project and any others shared with them, they open the "Shared with me" tab. The access they received can change later, because the person who created the project is able to adjust permissions or take access away.